**Messages cache on a thinking-stripping model: the first block sets the boundary**

The messages portion of the Claude API prompt cache holds only up to the earliest thinking block when the model strips earlier thinking. Thinking blocks carry Claude's reasoning. Claude Haiku 4.5 strips them by default, as do Claude Sonnet 4.5, Claude Opus 4.1, Claude Opus 4 and Claude Sonnet 4 on platforms that still serve them. As soon as a user message other than a tool result arrives, all earlier thinking blocks are removed, and the miss starts where the first one stood. Cached tools and the system prompt are kept.